**`${file:/secrets/...}` for Claude apps gateway on EKS**

`${file:/secrets/...}` is how `gateway.yaml` refers to credentials when Claude apps gateway runs on Amazon EKS in Anthropic's AWS example, a working example rather than a supported production deployment. The secrets are mounted as files at `/secrets`, and `gateway.yaml` itself is mounted from a ConfigMap.

```yaml
store:
  postgres_url: ${file:/secrets/postgres-url}
```

The Kubernetes Secrets behind those files can come from AWS Secrets Manager via External Secrets Operator or the Secrets Store CSI driver's AWS provider, or you can create them directly with `kubectl`.